**Postmortem: a Go chat tool that lost the start of Claude Managed Agents replies**

*What happened.* An internal command-line tool, written with the Anthropic Go SDK's beta Managed Agents calls, printed a session's activity to the terminal. Users reported that the earliest events after their message were sometimes absent from the output.

*Cause.* A refactor had moved the code that opens the event stream below the code that sends the message. A session's stream uses server-sent events (SSE) and carries only what happens once it is open. Events from the interval between the send and the opening of the stream were never delivered on it.

*What was not at fault.* The send itself was correct. A user message is an event: it travels through `client.Beta.Sessions.Events.Send`, is addressed by session ID, and fills the `OfUserMessage` variant of `anthropic.BetaManagedAgentsEventParamsUnion`.

*Fix.* The tool now follows the stream-first pattern, in which the stream is opened and only then is the message sent:

```go
stream := client.Beta.Sessions.Events.StreamEvents(ctx, session.ID, anthropic.BetaSessionEventStreamParams{})
defer stream.Close()

_, err = client.Beta.Sessions.Events.Send(ctx, session.ID, anthropic.BetaSessionEventSendParams{
    Events: []anthropic.BetaManagedAgentsEventParamsUnion{{
        OfUserMessage: &anthropic.BetaManagedAgentsUserMessageEventParams{
            Content: []anthropic.BetaManagedAgentsUserMessageEventParamsContentUnion{{
                OfText: &anthropic.BetaManagedAgentsTextBlockParam{
                    Text: "Review the auth module",
                },
            }},
        },
    }},
})
if err != nil {
    panic(err)
}
```

The `stream.Next()` loop that prints events comes after this block.

*Follow-up.* The team added one item to its review checklist: wherever a session's output is read from the stream, `StreamEvents` must appear before the `Send` whose results it is meant to show, and the `err` from `Send` must be checked.